**Code acceptance rate: what to do when it is low**

The code acceptance rate in Claude Code usage analytics is the percentage of Claude Code suggestions that an organization's team accepts, shown as "Suggestion accept rate." When the figure comes in lower than the organization expected, one response to consider is additional training on effective prompting techniques for its teams. The rate is visible to those with analytics access on Team plans, Enterprise plans and the Claude Console. Individual Pro, Max and Ultra subscribers cannot use these analytics at this time.